An OAuth client other than Claude could send your connector's authorization server a URL ending in `idp_hint=claude`, because adding it is open to anybody. The parameter is no evidence of who the person is or which client wants access. During sign-up with Claude, a Beta Service, the person can see who is asking on a page that gives the client's name, its `redirect_uri` host, and the email address of their account with you. That page is your permission screen, and you never skip it.